Yuki maintains a payments library and wants her CI job to start a Claude session on the team's test machines, working from a particular branch, without anyone opening a browser.

The Claude Code CLI can dispatch a session to a self-hosted environment (public beta on Team and Enterprise plans):

```bash
claude -p "<prompt>" --environment <environment-id> --output-format json
```

She runs it from a git checkout, because the CLI auto-detects the repository from the `origin` remote. Adding the optional `--ref <branch>` bases the session's checkout on a named ref. Both `--environment` and `--ref` need Claude Code v2.1.224 or later on the machine running the command.

The command creates the session and exits without waiting for Claude's reply. Yuki's job reads the answer separately, from the file a Stop hook on the test runner writes once the turn completes.